**Turning a list of LlamaIndex tools into one multi-document engine**

Once each filing's query engine is wrapped as a `QueryEngineTool` and collected in a Python list named `query_engine_tools`, a single call combines them into an engine that answers questions across both filings. The Claude Cookbook recipe published March 1, 2024, running Claude Opus 5.5, first executes `from llama_index.core.query_engine import SubQuestionQueryEngine`. It then builds the engine with `SubQuestionQueryEngine.from_defaults(query_engine_tools=query_engine_tools)`.